**Q: One request of mine to Claude's beta Messages API can involve several steps on the server, and I'd love to see where the tokens went at each step instead of one lump total. Is there anything like that?**

There is: `usage.iterations`, typed as `BetaIterationsUsage`, is a per-iteration token usage breakdown. It is an array in which each entry represents one sampling iteration, with its own input and output token counts and cache statistics. Entries are discriminated by `type` and come in four kinds:

- `BetaMessageIterationUsage`, for a sampling iteration
- `BetaCompactionIterationUsage`, for a compaction iteration
- `BetaAdvisorMessageIterationUsage`, for an advisor sub-inference iteration
- `BetaFallbackMessageIterationUsage`, for the fallback-model attempt of a server-side fallback request

Check each entry's `type` first, since the kinds measure different operations.